**Q: My function handlers keep crashing on badly typed arguments from Claude. Can I get the API to hold tool calls to my schema before they reach my code?**

Yes. The Claude API feature for this is strict tool use, and you enable it by adding `strict: true` to a tool definition. The inputs that Claude generates for that tool then follow the JSON Schema in its `input_schema`. Because the parameters are validated, your handlers receive arguments of the correct type.

```json
{
  "name": "get_weather",
  "description": "Get the current weather in a given location",
  "strict": true,
  "input_schema": {
    "type": "object",
    "properties": {"location": {"type": "string"}},
    "required": ["location"],
    "additionalProperties": false
  }
}
```

The guarantee holds when the response's stop reason is `tool_use`. It needs a supported model, such as `claude-opus-5-6`, and a schema within the supported JSON Schema subset.